A portfolio strategist has to brief her investment committee on where a country's economy and interest rates stand, and she wants growth, inflation, the shape of the curve and financing conditions in one view instead of five spreadsheets.

The `/macro-rates` command in the LSEG Financial Analytics Plugin builds that view. The plugin is partner-built and lives in Anthropic's GitHub repository anthropics/financial-services. Its macro and rates dashboard covers four things: key economic indicators, the yield curve with slope analysis, real rate decomposition (nominal yields split into breakeven inflation and a real rate), and swap spread context (swap rates compared with government yields).

To fill those parts, the command draws on LSEG tools for macroeconomic data, yield curves, inflation curves, swap pricing and historical data. She runs it with a country, for example:

```
/macro-rates US
```